**Claude Platform OAuth: prerelease status and governing terms**

Claude Platform OAuth, which includes the Linked billing flow for billing Claude API requests to a customer's organization, is prerelease software classed as a Beta Service. Two sets of terms apply: the developer's agreement with Anthropic, such as the Commercial Terms of Service, and the Service Specific Terms. While the beta lasts, its endpoints, parameters and behavior are all open to change, and it might not be suitable for production use.